Setting an assignee, moving a due date, changing a status or recording a dependency is project management work that can be done from a chat with Claude, along with creating or updating the projects, tasks and subtasks themselves. The Claude marketplace connector that covers this for users of the Productive agency management platform is named Productive.